**Replaying an attributed Office agents session turn by turn**

Seeing what a user asked, what a tool attempted, what came back, and whether the user explicitly approved works the same way in both Office agents deployment modes. On Amazon Bedrock, Google Vertex AI, or a gateway, the session must first be attributed to a user through identity provider logs; the remaining steps match Claude.ai deployments. In the custom OpenTelemetry collector's data, sort the `agent.query` spans by timestamp, then read `user.message`, `tool.input`, `tool.output`, and `tool.accept_decision`.